Unrestricted egress is the networking setting of the environment in the Chat SDK × Claude Managed Agents quickstart. Its `skill.md` reasons that networking posture follows what is in the sandbox, and this sandbox has no secrets and no shell, which leaves nothing for a hostile page to steal or run. One risk persists for any web-researching agent: a fetched URL could encode chat content. For forks that handle sensitive conversations, the advice is to switch to `limited` networking with an allowlist.